**Provider and identity variables in Claude Code**

Claude Code reads several environment variables that tell it where to send model requests and how to authenticate them. Each one belongs to a particular provider or sign-in method.

*Amazon Bedrock.* An Amazon Bedrock API key goes in `AWS_BEARER_TOKEN_BEDROCK`, which Claude Code uses for authentication. A second variable, `ANTHROPIC_SMALL_FAST_MODEL_AWS_REGION`, overrides the AWS region for the Haiku-class model, the model class associated with background tasks. It applies to both Amazon Bedrock and Amazon Bedrock Mantle. On Amazon Bedrock there is a condition: the override works only when `ANTHROPIC_DEFAULT_HAIKU_MODEL` or the deprecated `ANTHROPIC_SMALL_FAST_MODEL` is set as well. Without either one, Bedrock runs background tasks on the default Sonnet model or the primary model in the session region.

*Google Cloud's Agent Platform.* The variables for this provider carry `VERTEX` in their names. `ANTHROPIC_VERTEX_PROJECT_ID` holds the GCP project ID that requests are addressed to. `ANTHROPIC_VERTEX_BASE_URL` replaces the endpoint URL, which is what you need for a custom endpoint or for routing through an LLM gateway.

*Workload identity federation.* This sign-in method involves a federation rule and a token exchange. When the rule is scoped to more than one workspace, the token exchange has to be told which workspace to target, and `ANTHROPIC_WORKSPACE_ID` supplies that workspace ID.

A variable exported in the shell lasts for that terminal session. One placed under the `env` key of a `settings.json` file applies every time `claude` runs.